**Q: I don't have my Anthropic key yet. I assume the Rust MCP example client is useless until I do, right? I only wanted to see which tools my server exposes.**

You can do that part now. The Rust client from the Model Context Protocol (MCP) client tutorial does not read the key in its constructor. It reads the key later, at the moment a request goes to the Messages API. Connecting to an MCP server and listing its tools therefore works with no key at all.

The key becomes necessary once the client sends a query to the model. At that point, supply `ANTHROPIC_API_KEY` from the Claude Console, either in a `.env` file, which the client loads when it exists, or exported in your shell. Keep the key secure and add `.env` to `.gitignore`.